Changing the Files API store on a self-hosted Claude Managed Agents server doesn't migrate anything. The store is the bucket, or for servers on one host the directory, that holds each file's contents, and a file remains in whichever store first received it. Keep the earlier store after the change. The server can still read an earlier bucket that it has access to, while files in an earlier directory return a `500` error until you change back. The Files API is in preview on self-hosted servers.